A member may have saved "Instructions for Claude" or Cowork "Global instructions" text and still appear to have set neither. One cause is a domain claim on their personal account, where they either picked the option to start fresh or let the claim's deadline pass without responding. For these members, both values are withheld, even text saved afterward, by `GET /v1/compliance/organizations/{org_uuid}/user_preferences`, a beta endpoint of the Claude Compliance API.